**Comparison: Win32, WinForms and WPF with the Zoom Video SDK for Windows**

How an application displays video from the Zoom Video SDK for Windows depends on its UI framework. The video-sdk/windows skill in the partner-built Zoom plugin for Claude, published in Anthropic's knowledge-work-plugins repository, starts from two rendering paths. With the Canvas API, the SDK draws to the application's HWND, which is a Windows window handle, and the skill recommends this path. With the Raw Data Pipe, the application itself receives YUV video frames, and the skill labels this path advanced.

| Framework | Access to the SDK | Video handling | Thread marshaling |
|---|---|---|---|
| Win32 | Direct | Canvas API, SDK renders to HWND | None listed |
| WinForms | C++/CLI wrapper | Raw Data Pipe, YUV→Bitmap | InvokeRequired |
| WPF | Same wrapper | Adds Bitmap→BitmapSource and Freeze() | Dispatcher |

Of the three, the skill credits Win32 with the best performance. A Win32 program calls the SDK directly and leaves rendering to it.

The two .NET frameworks reach the C++ library through a wrapper written in C++/CLI, which connects native code to managed .NET code. A WinForms app takes frames from the Raw Data Pipe and converts each from YUV to a Bitmap. A WPF app builds on the same wrapper, converts the Bitmap again into a BitmapSource, and uses Freeze() and the Dispatcher.

For the image manipulation that .NET wrappers perform, the skill points to `LockBits`, which it says is 100x faster than SetPixel.